**Top users table stops at 100 people. We have more than that. How do I see everybody?**

Switch to the **Breakdown** tab (beta) on the **Analytics** page of the Claude government organization admin portal and set **Group by** to **Member**. Grouped that way, the tab lists every member with usage in the days you selected, up to 31 days per range. The **Top users** table is built differently: it ranks users by tokens, names up to 100 of them individually, and then shows a note saying how many more are not listed. The top users CSV file holds the same 100 at most, so exporting it won't get you further. The Analytics API is the other way to list more than the top 100 users.